**My script takes a screenshot and saves it as a PNG. Can I just hand Claude the file path?**

Send the file's contents in place of the path. In TypeScript, read the file with `fs`, convert the bytes to a base64 string, and give the Claude API an image block with a base64 source: `type: "base64"`, `media_type: "image/png"`, and the string in `data`.

```typescript
import fs from "fs";

const imageData = fs.readFileSync("image.png").toString("base64");

const response = await client.messages.create({
  model: "claude-opus-5-6",
  max_tokens: 16000,
  messages: [
    {
      role: "user",
      content: [
        {
          type: "image",
          source: { type: "base64", media_type: "image/png", data: imageData },
        },
        { type: "text", text: "What's in this image?" },
      ],
    },
  ],
});
```

A bare relative path like this one resolves against the current working directory. In an ES module, don't build the path from `__dirname`: it is undefined there and throws a `ReferenceError`.